Kwame's storefront project starts with a script his team wrote years ago rather than the framework's usual command. When he asks Claude to show the running app in the Code tab of Claude Desktop, the server that comes up isn't started the way his team starts it. He has been launching it himself and describing what he sees.

The preview server configuration is what needs adjusting. Claude writes the first version of that configuration based on the project, and uses it to start a dev server and open it in the Browser pane, Desktop's built-in browser. An app with a custom dev command may need a correction, so Kwame edits `.claude/launch.json` to match his setup.

Configured preview servers aren't available in an SSH session, so editing the file doesn't give him a preview there.